# Compatibility Matrix: Which Tool Can Create a Scheduled Managed Agent?

A scheduled Claude Managed Agent needs an agent, an environment and a deployment, the resource that starts sessions on a schedule. All three belong to setup. No per-run kickoff is sent at runtime, so no session loop is written. What varies is which installed tool creates them.

## Checks to run

| Check | Passing result |
|---|---|
| `ant --version` | 2.18.0 or later for the `ant apply` flow |
| `ant beta:deployments --help` | The CLI exposes deployment commands |
| `hasattr(client.beta, "deployments")` (Python) | The SDK exposes deployments |

The last two matter because deployments arrived later than the rest of Managed Agents. An installed version may lack `ant beta:deployments`, `client.beta.deployments` or `client.beta.deployment_runs`.

Authentication also differs. Claude Platform on AWS uses `AWS_REGION` and `ANTHROPIC_AWS_WORKSPACE_ID` where others run `ant auth login`. Claude Models on Google Cloud (Anthropic managed) calls for the latest `ant` and a setup of its own.

## Routes

**`ant apply`.** Add `deployments/<name>.md` to the command that applies the agent and environment files. The file points to both by path, or to a reused environment through its `env_...` ID in `environment_id`. Frontmatter carries `schedule`, `async_tools` and the remaining create fields, and the body turns into a `user.message` kickoff. An Outcome kickoff instead uses `initial_events` in the frontmatter with an empty body, and the two are never combined.

**SDK.** This is the fallback when `ant` is declined or cannot be installed. Run `environments.create()`, then `agents.create()`, once, and save the IDs. After that, call `deployments.create()` with `schedule`, `initial_events` and `async_tools`. Keep `agents.create()` out of any unguarded block that also calls `sessions.create()`, since that makes a new agent per run. In a single script, wrap it in `if not os.getenv("AGENT_ID"):`.

**Raw HTTP.** When the deployment calls are missing, send `POST /v1/deployments` with the `managed-agents-2026-04-01` beta header, and note what an upgrade would simplify.